**How long before a Claude model is deprecated?**

About one year has been the usual span between the first release of a Claude model and its deprecation by Anthropic, going by what has happened with most models so far. A person who grows attached to one model's character benefits from knowing that pattern. For this reason, Anthropic advises users to stay generally aware of the model lifecycle, in which deprecations and retirements are routine, as they relate to Claude models.